Fifteen percent of a day is several hours, yet a daily agent job in Claude Managed Agents (beta) is never jittered by more than 9 minutes, because the load-spreading delay is capped there. The full rule for scheduled deployments, which start sessions from a cron schedule, is up to 15% of the gap between runs, with a 5-second floor and that 9-minute ceiling. None of this offset appears in the listed next fire times, since `upcoming_runs_at` reports only the schedule as configured.